Groups in Claude Enterprise are owned at the parent level. A parent organization can hold several linked organizations, and all of them share its groups. An Enterprise Admin API key that reads or edits groups is therefore working on shared objects, unlike most scopes, which stay inside one organization. The scopes in question are `read:rbac_groups` for reading and `write:rbac_groups` for changes.